An agent that keeps calling tools over a long task may reach its token threshold repeatedly, and the Claude Messages API can summarize the history more than once as a result. The prompt's final state is then set by the newest summary, which stands in for the content ahead of it. That newest summary is the last `compaction` block in the conversation, produced by threshold compaction under the `compact-2026-01-12` beta.